On his personal Max plan, Kofi runs throwaway prototypes in the Claude Code CLI with `--dangerously-skip-permissions`. He wants the same behaviour in the Code tab of the Claude Desktop app. A friend on a company Team plan asks him how to get it too.

The Desktop equivalent of that flag is Bypass permissions mode, and who controls it depends on the plan. On Pro, Max, and Ultra plans, the user enables it. Kofi turns on "Allow bypass permissions mode" in **Settings > Code** or **Settings > Claude Code**.

His friend's case is different. On Team and Enterprise plans, organization policy controls Bypass permissions mode, so whether she can use it is determined by her organization's policy. Kofi's instructions for the settings toggle apply only to Pro, Max, and Ultra.